Three internal tools at Aisha's company read Plugin data from the Claude API: a dashboard, a nightly export and a checker that validates Plugins. She has been budgeting each tool's request volume separately, as though each endpoint had its own allowance.

The allowance is shared. List Plugin Marketplaces (`GET /v1/organizations/plugin_marketplaces`), which lists the marketplaces that Plugins live in, has a rate limit of 300 requests per minute, and all Plugins API `GET` and validation requests draw on that same limit. It is counted for the organization the key was created in, or for the parent organization if the key has no organization of its own.

Aisha should add up the traffic of all three tools and keep the total within 300 per minute. Raising `limit` from its default of 20 toward 1000 cuts the number of list requests. The Plugins API is for Claude Enterprise organizations only, excluding those with HIPAA readiness enabled.